# How to turn on native compaction in the Claude API (Python)

Native compaction lets the Claude API summarize a long conversation automatically, so that an agent continues from the summary instead of the full history. It is a beta feature, configured as a context edit, meaning an entry in the `edits` list of `context_management`.

**Step 1: supply the beta and the edit.** Both values are needed together:

```python
betas = ["compact-2026-01-12"]
context_management = {
    "edits": [
        {
            "type": "compact_20260112",
            "trigger": {"type": "input_tokens", "value": 180_000},
        }
    ]
}
```

The two identifiers look alike but are spelled differently. The beta, `compact-2026-01-12`, separates every part with hyphens. The edit type, `compact_20260112`, has one underscore followed by an unbroken date.

**Step 2: choose the trigger value.** The trigger has the type `input_tokens`, and its `value` is the token threshold at which compaction starts by itself. Your code does not need to count tokens or decide when to summarize. The lowest threshold allowed is 50K tokens. The 180,000 above is the figure from the Claude Cookbook's research-agent example (published March 20, 2026).

**Step 3: return the compaction block.** When compaction fires, the response includes a content block of type `compaction`. With `block` as that content block, serialize it into the conversation you send next:

```python
{"type": "compaction", "content": block.content}
```

On the following request, the API drops everything that comes before this block, and the agent works from the summary onward. Because the earlier turns are then out of the context, exact wording and some specific numbers from them may no longer be available to the agent.